**Claude has pulled the data on my holdings. How do I ask how the portfolio did overall, and versus the market?**

Move to the Analyze phase of Claude Academy's portfolio performance review workflow, which follows data retrieval from FactSet. The example prompt, written for a technology portfolio of MSFT and AAPL, opens with two requests:

```
Calculate the weighted average portfolio return based on position sizes for each time period. Compare each holding's total return against the NASDAQ-100 index returns.
```

The first gives one return figure per period, weighted by position size; the periods retrieved earlier are 1-month, 3-month, YTD (year-to-date) and 1-year. The second uses the NASDAQ-100 as the benchmark for every holding. The workflow assumes that the necessary integrations are enabled in Claude.